Ingrid, an org admin at a publishing house, changed how a Claude plugin is set up for the editors' group, regretted it, and cannot remember what the setting was beforehand.

Her change was logged in the Compliance API activity feed (`GET /v1/compliance/activities`) as a `plugin_installation_preference_updated` activity. The field she needs is `previous_installation_preference`, the installation preference value before the change.

That value comes from the same level as the change itself, either organization or group. Ingrid's record has a `group_id`, which marks a group-level override, so the earlier value is the editors' group's own and not the organization's. If the field is absent, no preference was set at that level before. In Ingrid's case, an absent field would mean that the group had no override until she added one, and so there is no earlier group value to restore.